When the logs of a self-hosted Claude Managed Agents server refer to a single sign-on issuer, they use a label that the operator chose. That same label is stored in a second place, as part of the recorded creator of each resource. It comes from the `name` field of the issuer's entry in `auth.issuers`, the list of accepted OpenID Connect issuers in the YAML settings file. Every entry has to supply it, since the server has no default value.